A print shop's agent sends large jobs to a production queue. During long jobs the client's live connection sometimes closes with no error, and after a restart the client can't tell which jobs it already submitted, because it tracked them in memory.

For a Claude Managed Agents session (beta, header `managed-agents-2026-04-01`) with async tools, in which the agent keeps working while tool calls run, this is a case the client has to handle. An event stream can drop, and the server can end it with no error after several minutes with no event.

The client needs two records, kept in storage that outlives it:

* Each call's ID, written before the client starts the call
* Each call's result, written before the client sends it

Then it reconnects to the session. The stored IDs show which print jobs already started, and the stored results are available to send.